**Q: People keep telling me to pass a "session ID" to `--resume` in Claude Code, but I ran `claude -p` and just got text back. Where is this ID supposed to come from?**

Ask for JSON output. When you run Claude Code non-interactively with `claude -p` and add `--output-format json`, the JSON it prints includes a `session_id` field. That value identifies the conversation, and it is what `--resume` expects.

```bash
claude -p "Start a review" --output-format json | jq -r '.session_id'
```

This prints the ID by using `jq` to read the field. In a script, store it in a variable and reuse it:

```bash
session_id=$(claude -p "Start a review" --output-format json | jq -r '.session_id')
claude -p "Continue that review" --resume "$session_id"
```

The second call continues that same conversation with a new prompt.